The crate name `anthropic` covers two different projects, and the version number tells them apart. Releases numbered 0.0.x belong to a community crate with its own interface. Anthropic's official Rust SDK for the Claude API, which is in beta, begins at 0.1.0. When `cargo add` selects 0.0.x, either the toolchain or the project's `rust-version` is too old. Remove the crate, update the outdated item, and add the crate again:

```bash
cargo remove anthropic
# update the toolchain or the project's rust-version
cargo add anthropic
```